**Comparing the workflow list with the notebook list in the Building Effective Agents Cookbook**

The README of the Building Effective Agents Cookbook, kept in the anthropics/claude-cookbooks GitHub repository, contains two lists that are easy to confuse. One names agent workflows by category. The other names the Jupyter notebooks that hold the detailed examples.

The workflow list has two headings, Basic Building Blocks and Advanced Workflows. Under Basic Building Blocks come Prompt Chaining, Routing and Multi-LLM Parallelization. Under Advanced Workflows come Orchestrator-Subagents and Evaluator-Optimizer.

Three entries of the notebook list have titles that resemble those names:

| Name in the workflow list | Notebook with a similar title | File |
|---|---|---|
| Basic Building Blocks (category) | Basic Workflows | `basic_workflows.ipynb` |
| Evaluator-Optimizer (advanced) | Evaluator-Optimizer Workflow | `evaluator_optimizer.ipynb` |
| Orchestrator-Subagents (advanced) | Orchestrator-Workers Workflow | `orchestrator_workers.ipynb` |

The wording differs between the lists in two places. First, the category is called Basic Building Blocks while the notebook is titled Basic Workflows, and no notebook title names Prompt Chaining, Routing or Multi-LLM Parallelization individually. Second, the advanced workflow is listed as Orchestrator-Subagents, but the notebook uses the word "Workers" in both its title and its filename. Evaluator-Optimizer is the one name that reads the same in both lists.